Jun 15, 2026 ended Claude API availability for `claude-opus-4-20250514` and `claude-sonnet-4-20250514`, the IDs of Claude Opus 4 and Claude Sonnet 4. On Aug 5, 2026, `claude-opus-4-1-20250805` followed, which is Claude Opus 4.1. Code that still names one of these IDs points at a retired model. Amazon Bedrock and Claude Models on Google Cloud (Google managed) keep separate schedules.